Test cases are the starting point for a classification evaluation with Claude. Before running the evaluation, a developer should develop test cases and take a look at Anthropic's guide to developing test cases. These two steps are the ones given as the reference answer in the evaluation log of the Claude Cookbook guide "Retrieval augmented generation", published July 2, 2024.